The Unity Video SDK skill in the partner-built Zoom plugin for Claude (anthropics/knowledge-work-plugins on GitHub) lays out a primary implementation path with five steps:

1. The backend generates a short-lived Video SDK token.
2. Unity initializes wrapper objects and event bindings.
3. Unity joins the session with a session name and user identity.
4. Unity updates the scene/UI based on SDK callbacks.
5. Unity leaves the session and disposes of wrapper resources cleanly.

Only the first step belongs to the backend, and the other four happen in Unity.